To see which methods a particular Zoom Windows Meeting SDK interface requires, a developer can search that interface's header for pure virtual declarations, which end in `= 0`. For the authentication header the command is `grep "= 0" SDK/x64/h/auth_service_interface.h`, and for the meeting header it is `grep "= 0" SDK/x64/h/meeting_service_interface.h`. Searching with a wildcard covers every header in that directory at once, as the partner-built Zoom plugin's guide shows:

```bash
grep "= 0" SDK/x64/h/*.h
```